Patients at a chain of veterinary clinics get booked through a scheduling server that Claude reaches from Claude Enterprise. The developer issued the server certificate from the clinic's own authority a while back and assumes that something in the background will refresh it.

Nothing will. When an MCP tunnel in Claude Enterprise uses your own certificates, no job renews a server certificate that you issued, and requests fail once it expires. The developer has to track the expiry date and renew before it arrives: issue a new `tls.crt` and `tls.key`, check them, and write them to each install.

The duty differs when the tunnel's setup component issues the server certificate. In that case the developer doesn't follow the manual renewal tasks and checks that renewal runs instead.